**Q: I started setting `CLAUDE_CONFIG_DIR` for Claude Code. My personal rules are still in `~/.claude/rules/`, and that's always the right spot for them, isn't it?**

Not once that variable is set. User-level rules are the personal rule files that apply to every project on your machine, and `~/.claude/rules/` is their usual home. With `CLAUDE_CONFIG_DIR` set, they belong in the `$CLAUDE_CONFIG_DIR/rules/` folder instead.

You don't have to relocate the files you already have. Make `$CLAUDE_CONFIG_DIR/rules` a symlink to `~/.claude/rules`, and you keep using your existing rules:

```bash
ln -s ~/.claude/rules "$CLAUDE_CONFIG_DIR/rules"
```